**Q: I've done technical SEO for years and care mostly about markup. Does the Botify plugin for Claude include anything for working with HTML?**

A: Yes, going by the tool names. Botify MCP, the plugin in the Claude marketplace that brings Botify's GEO and SEO data into Claude, lists five HTML tools among its 24 tools. They are `html_code_executor`, `html_fetch`, `html_grep`, `html_pageworkers_preview` and `html_structured_data`. All five share the `html_` prefix. The marketplace listing shows only the names of these tools, so it does not spell out the inputs or outputs of any of them.